**Finding my installed version and deciding whether to upgrade**

*Question:* Self-hosted Claude Managed Agents. How do I tell which version I'm running, and do I need to move?

*Answer:* Look at the name of the archive that you installed from, because the release number is part of it. Compare that number with 0.20.0: any earlier release should be upgraded, whether you deploy on Kubernetes or on Docker Compose. The size of the gap doesn't add installs. A deployment on 0.17.0, for example, can go straight to 0.20.0 without installing 0.18.0 or any other release in between. You do still have to make the release-specific changes, listed under "From" headings in the upgrade procedure, that cover the releases you're passing over.